The `content` array of a `search_result` block sets how precise citations from the Claude Messages API can be. A `search_result` block carries your own material for Claude to cite, and the text block is the smallest citable unit: citations cover whole blocks, never substrings inside one. Splitting the material into smaller, focused text blocks gives Claude finer citation boundaries, for example one block for authentication and another for rate limits.